**I thought a local session transcript from the Claude Compliance API was the full request. Where are the system prompt and Claude's thinking?**

They are left out. Transcripts from `GET /v1/compliance/apps/sessions/local/{local_session_id}/messages` never include extended-thinking content. The request's `system` field is never included either; when it was set, the endpoint emits a presence-only marker message, which shows that a system prompt existed without showing its text. The request's `tools[]` definitions never appear as transcript messages.

Project-level instructions are treated differently. Instructions such as CLAUDE.md files are included, and they appear in the message stream as a user-role context block.